When a developer decides how long a Zoom Cobrowse authentication token (a JWT) should stay valid, the recommended answer is a short lifetime. Short-lived tokens are one of three guidelines, alongside never exposing the SDK secret client-side and separating tokens by role. The recommendation belongs to the "JWT Authentication" guide of the cobrowse-sdk skill, part of the Zoom plugin that appears under `partner-built` in the anthropics/knowledge-work-plugins repository.